**Q: What tool calls should I expect to see in the last demo of the Cookbook's chief of staff notebook?**

The recorded run, in a Claude Cookbook notebook that uses the Python Claude Agent SDK and is configured for Claude Opus 5.5 (`claude-opus-5-5`), asked about the budget impact of hiring 3 senior engineers. Its activity log shows this order:

1. The main agent made two Glob calls and then four Read calls.
2. It delegated to a subagent, a specialist agent that works in a separate context. The log prints this step as `Task()`.
3. One Bash call and three more Read calls followed.
4. A Write call saved the report.

The prompt told the agent to update `hiring_decision.md` in `/output_reports` or create a new file there, which accounts for the closing Write.